`copyedit_section.md`, the prompt that makes Claude a copy editor in Anthropic's Clinical Trial Forecast skill, lists the structure that a rewrite has to preserve. Headings, heading levels, tables, figures and captions are kept, and so are equations written between `$$ … $$` delimiters. The "Key findings" bullets also remain, but Claude is told to write each one as a single full sentence of 18–30 words that includes its number and its reason.